The Content Quality Assessment in the competitive-brief skill, which ships in the marketing plugin of Anthropic's knowledge-work-plugins repository, judges content on five measures. Depth asks whether it is surface-level or comprehensive. Freshness asks whether it is regularly updated or stale. Engagement looks at whether posts get comments, shares and links. Production value separates text-only content from multimedia, and thought leadership separates original insights from rehashed content.